**I'm modeling our bucket state as failed, recovered, failed, recovered, driven purely by Anthropic's storage webhooks. Safe design?**

It will break. With organization webhooks (beta, Claude API), either customer-owned storage event can go missing, so strict alternation isn't guaranteed. Your handler may see two `external_storage.failed` events back to back, or an `external_storage.recovered` that no `external_storage.failed` preceded. Accept both sequences without erroring.

For the same reason, the events need backup signals. While you send requests, monitor that objects are actually arriving in the bucket. Also run a catch-up for missed events on a regular schedule, such as once a day, by listing your buckets and looking at each one the daily check covers.